**How to find and replay the Dario and Daniela Amodei session from Code w/ Claude 2026**

Ami Vora moderated a conversation with Dario Amodei and Daniela Amodei at Code w/ Claude 2026 San Francisco. Someone who missed it, or who wants to see it again, can watch the recording on claude.com.

1. Open the session's page, which sits under the `code-with-claude` path on claude.com:

   ```
   https://claude.com/code-with-claude/session/a-conversation-with-dario-amodei-daniela-amodei
   ```

2. Confirm that it is the right session. The title is "A conversation with Dario Amodei & Daniela Amodei," and the description names Ami Vora as the person who moderated it.

3. Choose "Watch recording" to reach the replay.

This conversation is one of the recordings that claude.com offers from the San Francisco event. According to the site, that material consists of keynotes, demos, and conversations with the teams behind Claude, all recorded at Code w/ Claude 2026 San Francisco.

A reference to the recording can identify it by four details: the title ("A conversation with Dario Amodei & Daniela Amodei"), the moderator (Ami Vora), the event (Code w/ Claude 2026 San Francisco), and the site that offers the replay (claude.com).